**We've got a service account set up and now I'd like to attach a workspace to it, then double-check which workspaces it ended up with. Which Claude API calls do that?**

Both steps use the `workspaces` path beneath the service account, part of the Claude API's beta Service Accounts endpoints. POST adds a workspace to the account, and GET lists the account's workspaces:

```
POST /v1/organizations/service_accounts/{service_account_id}/workspaces
GET /v1/organizations/service_accounts/{service_account_id}/workspaces
```

The operations are named Add Workspace To Service Account and List Workspaces For Service Account. For each of them you authenticate with an OAuth access token holding the `org:admin` scope, because Admin API keys are not accepted on these endpoints.